**If I write my own JSON Schema for MCP App tools, the SDK validates arguments for me, right?**

I'm skipping zod and defining the tools Claude can call in my view by hand. What do I need to set up?

**Answer:** No, the handlers don't validate arguments, so your code must check them. The hand-written route for app tools has three pieces in the view's script:

* `app.onlisttools` returns the tool definitions.
* `app.oncalltool` runs each call and checks its arguments.
* The `App` constructor gets `{ tools: { listChanged: true } }` as its second argument.

```ts
const app = new App(
  { name: "Shopping list", version: "1.0.0" },
  { tools: { listChanged: true } }
);
```

App tools let Claude change what your MCP App shows while it's open, and they aren't available in every organization or conversation.